A manufacturer runs Claude Enterprise with a parent organization and two child organizations, one for Europe and one for Asia. The European admin makes the "Quality" group findable by name, and her staff can now see it. A colleague in Asia reports that his staff still can't, even though the group exists there with the same members.

Nothing is broken. Groups, group membership, and SCIM sync (directory sync from the identity provider) are managed at the parent organization level and shared across child organizations, which explains the matching membership. Visibility settings, which govern who can discover a group, share with it, and see its members, are configured per organization. A change in one organization doesn't affect any other.

To get the same result, an admin of the Asian organization opens Quality's edit form there and turns on "Discover this group."